What a Claude Code loop costs is shaped heavily by two choices: which model runs it and which effort level is selected. These rank among the biggest levers on cost for an agent that repeats cycles of work until it hits a stop condition. The claim is made by the authors of the June 30, 2026 article "Loop engineering: Getting started with loops," next to tips such as using cheaper and faster models where a task allows.